Having set `pool_mode` to `session`, the developer of a brewery's inventory assistant wonders whether a reload of PgBouncer finishes the job. His self-hosted Claude Managed Agents servers use that connection pooler, and he is leaving transaction mode before the 0.20.0 upgrade.

A reload alone isn't enough: some API requests fail, and sessions can stop answering for several minutes unless the servers restart. Because he runs PgBouncer himself, he can stop it with its `SHUTDOWN` command and start it again.

If he reloads instead, or if a provider manages PgBouncer, the servers must restart right after the change. On Kubernetes:

```bash
kubectl -n cma-server rollout restart deployment -l anthropic.com/role=server
```

On Docker Compose, from the running stack's directory:

```bash
docker compose restart cma-server
```

On release 0.15.0 or earlier, the Compose service in that last command is `cma-onprem`.